**Locating the text block before parsing a Claude moderation verdict (Python)**

A moderation verdict has to be taken out of `response.content` before a program can use it. One way is to pick the first block whose `type` equals `"text"` and hand its text to `json.loads`:

```python
text_block = next(block for block in response.content if block.type == "text")
assessment = json.loads(text_block.text)
```

The prompt prepares for this step by telling Claude to answer with ONLY a JSON object and to leave out markdown formatting and code fences. That object carries a Boolean `violation`, a `categories` list and, on a violation only, an `explanation`. Anthropic's `moderate_message_with_definitions` example for the Claude API works this way.